**An allowed domain, yet the page stays closed**

A page can sit on a domain that the tool's domain list permits, pass the organization's web search and web fetch settings in the Claude Console, and remain out of an agent's reach. One cause in Claude Managed Agents (beta) is that the address has not yet shown up in the session. Domain lists and Console settings govern both web tools, `web_search` included, but the requirement that a URL has appeared earlier in the session is specific to `web_fetch`.